It is Monday morning, and Devika wants to know which of her clients need attention before this week's reviews. Her clients' custodial data sits with Schwab Advisor Services. The Charles Schwab connector in Claude for Financial Advisors, Anthropic's suite of connectors and skills for advisors, connects Claude to Schwab Advisor Services custodial data. That data includes balances, positions, transactions, cost basis, alerts and money-movement status. With it available in Claude, an advisor can review client information, see which clients need attention and prepare for reviews. Connectors exist so that an advisor can work with a client's information in one place, so Devika can look at a client's alerts, positions and money-movement status in Claude while she gets ready for that client's review.